While drafting a prompt, a developer might try it in Anthropic's Console interface before calling the Claude API from code. Under legacy zero data retention (Legacy ZDR), the later call is covered when it uses eligible Messages API features, but the earlier trial is not. The arrangement excludes every kind of usage in the Claude Console, and that includes prompts run in playground.